Picking up an eval hill-climb in a later session carries a risk: the loop can drift back to raising the Claude-powered app's score with no warning, though the user asked for something else. The protection is to write the aim into the climb's state file as soon as it is agreed. A climb that reduces cost and keeps accuracy in place would store:

```json
"approve_each_round": false,
"goal": {"target": "cost_usd", "direction": "lower", "hold": ["accuracy"]}
```

The second line is the `goal` object of `_state.json`, with its `target`, `direction` and `hold` keys.